**Q: Provider check fails or a code comes back invalid early in the prior auth intake. Does that affect the recommendation later?**

It is meant to carry forward. In the Prior Authorization Review skill (anthropics/healthcare repository), the Intake & Assessment subskill tells Claude to store validation failure status for Step 5, specifically `provider_verified` and code validity. Claude then checks that status against the rules in rubric.md, the skill's file of decision logic. Ignoring provider verification status when calculating the recommendation is listed as a mistake under the critical heading of decision policy enforcement. For codes, the subskill states the outcome: per rubric.md, an invalid ICD-10 or CPT/HCPCS code results in automatic PENDING status, to request code clarification or a corrected submission.